HTTP 400 and HTTP 413 are the rejection codes tied to `initial_events` on a Claude Managed Agents session create request. A 400 comes back in three cases: the list has more than one `user.define_outcome` event, a `user.define_outcome` event has no `rubric`, or the list contains more than 100 file-sourced `document` content blocks counted across all of its events. A 413 comes back when the request body is larger than 32 MB.